Henrik looks after the engineering workspace in a company with several Slack workspaces. His workspace has Claude join channels starting with `eng-`, but a new channel, `eng-social`, never got Claude. He can't delete the company-wide rule that seems responsible.

Two Claude Tag rules explain it. First, an entry in **Blocked channel patterns** takes priority over an **Auto-join channels** pattern that matches the same channel. The organization blocks `*-social`, which beats his `eng-*`.

Second, each workspace inherits the patterns on the **Slack** page under **Claude's access > Channels**. A workspace scope, meaning that workspace's own settings page, can add its own patterns but can't remove the organization's. If Claude should work in `eng-social`, the `*-social` pattern has to be changed where it was set, on the **Advanced** tab of the **Slack** page.